Logs from a warehouse inventory chatbot show an odd entry: a reply that contains a summary item with nothing in it. The cleanup job that trims old turns is due to run next.

That job must skip this reply. Threshold compaction, the beta Messages API feature (header `compact-2026-01-12`, edit type `compact_20260112`) that condenses older context, can return a `compaction` block without generating a summary:

```json
{
  "type": "compaction",
  "content": null
}
```

The API ignores such a block, and nothing has been compacted. The original messages are still needed and must be kept. The cleanup job should therefore test the block's content, not merely its presence. An empty value appears as `None` in the Python SDK, `nil` in Ruby, `Optional.empty()` in Java, and `""` in Go, where the field is named `Content`.